`CLAUDE_CODE_MCP_SERVER_NAME` is a variable that Claude Desktop on 3P normally sets when it runs a `managedMcpServers` entry's `headersHelper` script, the executable that prints HTTP headers as JSON. Its value is the entry's `name`, which lets a single script serve several MCP servers. Put the variable in double quotes, compare it with the names you expect, and do not pass it to another command.

```sh
#!/bin/sh
case "$CLAUDE_CODE_MCP_SERVER_NAME" in
  tickets) echo '{"X-Tenant": "a"}' ;;
  wiki)    echo '{"X-Tenant": "b"}' ;;
  *)       exit 1 ;;
esac
```